# Runbook: retiring a repository's WIF access to Claude Platform

When a GitHub repository is shut down, its Workload Identity Federation (WIF) resources should go with it. Three objects are involved. The federation issuer (`fdis_...`) registers the OIDC identity provider. The service account (`svac_...`) is the non-human identity that federated tokens act as. The federation rule (`fdrl_...`) ties the two together: a JWT from the issuer that meets the rule's match conditions can mint a token acting as the rule's target.

**1. Authenticate.** Put an OAuth token with the `org:admin` scope in `ANTHROPIC_AUTH_TOKEN`. An Admin API key is not accepted here, even for reads. Unset `ANTHROPIC_API_KEY`, because the SDK uses the key instead of the token while that variable is set.

**2. Find the rules and archive them** with the Python SDK:

```python
import anthropic

client = anthropic.Anthropic()

rules = client.organization.federation.rules.list(
    issuer_id="fdis_01ABCDEFabcdef0123456789XY"
)
for rule in rules:
    print(f"{rule.id}: {rule.name}")

rule = client.organization.federation.rules.archive("fdrl_01ABCDEFabcdef0123456789XY")
print(f"archived_at: {rule.archived_at}")
```

The `issuer_id` filter is optional; omit it to list rules without filtering by issuer.

**3. Archive the service account, and the issuer if nothing else uses it.** Order matters. Either call returns `400` as long as a live rule still references the resource.

**4. Verify.** Archived items drop out of list results by default, so pass `include_archived=true` to see them. Raw list calls take `limit` (1 to 100, default 20) and a `page` value copied from the previous response's `next_page`.

If the run is interrupted, start it again. Archiving is a soft delete and is idempotent, so repeating it on an archived resource succeeds.